**Q: How do I force earlier auto-compaction in a cloud session?**

Shrink the auto-compact window. Claude Code reads the window size from the `CLAUDE_CODE_AUTO_COMPACT_WINDOW` variable, so add it to the environment variables of the cloud environment your session runs in and give it a smaller number. For example, set `CLAUDE_CODE_AUTO_COMPACT_WINDOW` to `150000`. With a smaller window, the cloud session summarizes the conversation sooner. This works whichever model the session uses, which makes it handy on Claude Haiku 4.5, Claude Sonnet 4.5, Claude Opus 4.5, earlier models, and Sonnet 4.6 or Opus 4.6 with extended context, since cloud sessions on those can reach the context limit before compacting.